**Q: Claude in Chrome timeout for long batched browser calls?**

Since Claude Code 2.1.326, a long `browser_batch` call in Claude in Chrome has 150 seconds to answer. The earlier limit was 90 seconds. The extra minute was added so that fewer finished results are lost. Claude in Chrome got another change in that version: permission requests from a terminal session over Remote Control now name, on claude.ai, the site Claude wants to act on, including when that site is already allowed.